# Block or continue: how Claude Code treats a timed-out Agent SDK hook

Every hook callback registered through the Claude Agent SDK runs against a deadline. Once the deadline passes, the callback is cancelled and its output is thrown away. What follows depends on the event.

**Events where the action doesn't happen.** A timed-out `PreToolUse` callback, which runs before a tool call, causes Claude Code to block that call. If all the other hooks returned nothing or only `allow`, Claude is told that the hook didn't respond before its timeout, and the turn continues. If a different hook had already denied the call, Claude still receives that hook's reason, and the timeout text can follow it.

On `UserPromptSubmit` and `UserPromptExpansion`, the prompt is blocked with a message that names the hook and the timeout, and the session continues. Before Claude Code v2.1.208, the query ended with `error_during_execution` instead.

A silent `PreModelSwitch` callback blocks the model switch, since a hook that gave no answer hasn't approved it. A silent `WorktreeCreate` callback makes worktree creation fail with an error.

**Events where work proceeds.** After a `PostToolUse` or `PostToolUseFailure` timeout, Claude Code keeps the tool result and the turn continues. A timed-out `SessionStart` callback (a callback hook in TypeScript only) counts as returning no output, so the session uses what the other `SessionStart` hooks produced. For `Notification`, `PreCompact` and `PostModelSwitch`, Claude Code logs the failure and continues.

`PreCompact` can be moved into the blocking group: setting `onFailure: "block"` blocks compaction when the callback times out.